**Q: Rust: which `use` lines and builder calls get me a Claude client for `bedrock-mantle`?**

Import `platforms::bedrock_mantle` and `types::messages::{MessageCreateParams, MessageParam}` from the `anthropic` crate (added with `cargo add anthropic --features bedrock`). Then build the client for Claude in Amazon Bedrock with `bedrock_mantle::ClientBuilder::from_env()` and set a region.

```rust
use anthropic::{
    platforms::bedrock_mantle,
    types::messages::{MessageCreateParams, MessageParam},
};

let client = bedrock_mantle::ClientBuilder::from_env()
    .region("us-east-1")
    .build()?;

let question = MessageParam::user("Hello, Claude");
let params = MessageCreateParams::new("anthropic.claude-opus-5-5", [question], 1024);
let message = client.messages().create(params).await?;
println!("{}", message.text());
```

`MessageParam::user` makes the user turn. `MessageCreateParams::new` takes the model ID (Claude Opus 5.5 here), the messages, and the token limit, in that order. The `create` call is async, so await it, and `message.text()` gives you the reply to print.